**Q: Say my skill's schema doesn't match any ready-made CAISey template. There's still a set pattern for wording the question, right?**

A: There is. For any other schema about a household (a schema being the list of fields the read was handed), `ask-caisey.md` in Anthropic's Claude for Financial Advisors plugin has Claude build the question to CAISey, CAIS's assistant, in three parts. It opens with "For {household}, please give", where `{household}` is the subject. Next comes each field in plain words, in the order Claude was handed them. Last is the identity request: "Please name the household you are answering about, and if more than one household matches, list them instead of answering."